`status_code` and `attempt` are two attributes of `claude_code.api_error`, the OpenTelemetry event that Claude Code logs when an API request to Claude fails. `status_code` holds the HTTP status code as a number. Errors that aren't HTTP errors, such as connection failures, leave it absent. `attempt` counts the attempts made, and the count includes the initial request, so the first try is part of the total rather than excluded from it.